**I assumed 401 and 403 were interchangeable for getting Claude to re-authenticate against my MCP server. My 403s just end the call. What's wrong?**

They aren't interchangeable. Claude re-authenticates on a `403` in one case only: scope step-up, where a signed-in user's token lacks a scope that the tool needs. The response must carry a `WWW-Authenticate` header with `error="insufficient_scope"`:

```http
HTTP/1.1 403 Forbidden
WWW-Authenticate: Bearer error="insufficient_scope", scope="orders:write"
```

With that challenge, Claude prompts the user to re-authorize and, on consent, retries the tool call. Every other `403` from an MCP server is surfaced as a terminal error, which is what you're seeing. For a protected tool call that has no valid bearer token, send `401` with a `WWW-Authenticate` header instead.